Mei-Lin, an infrastructure engineer at a publishing house, is drawing a diagram of who can do what in her company's Anthropic organization. She has a build pipeline that is not a person, and she is unsure how to represent it or where its permissions should be written down.

In the Claude API, the pipeline is represented by a service account: a named, non-human workload identity within the organization. A service account is a pure identity, consisting of a name plus the organization it belongs to. Workload identity federation rules target it, and authorization lives on whatever references the account, namely those federation rules.

On her diagram, Mei-Lin therefore draws the account as a labeled box and attaches authorization to the rules that point at it. She creates the account itself with `POST /v1/organizations/service_accounts`, using an `org:admin` OAuth token.